Leila's four-person team at a payments startup has forty reported weaknesses and time this sprint to fix perhaps six. She needs a defensible way to choose which ones.

Claude Security gives each finding, meaning each vulnerability it reports, two things that help her rank them. One is a severity rating, judged against the project's threat model, which Claude Security generates from the code and the team can edit. The other is an explanation of how an attacker could reach the vulnerable code. Anthropic's stated purpose is that teams can fix what is actually reachable first. Findings can also include a diagram of the attack path, though not necessarily every one does. These details come with the version announced on October 21, 2026, in public beta for Claude Enterprise customers.